A lawyer in private practice, working solo or at a firm of any size, handles many clients and matters, and context from one engagement must not leak into the next. Anthropic's claude-for-legal repository on GitHub addresses this in its employment-legal plugin, also called the Employment Counsel Plugin, with a thin layer of file management. That layer can open a workspace for a matter, list the existing ones, change which is active, close one, or detach from all of them. It is the skill named `matter-workspace`.